**Shift handoff note: two Safety Case responses in flight**

Sam, here is where our Enterprise Frontier Safeguards (beta) queue stands. As a reminder, each Safety Case is Anthropic asking us to investigate some messages, and we answer by putting `review-responses/<case_id>.json` in our Amazon S3 Case bucket within 7 calendar days.

**Case A, written two hours ago.** Its Safety Case file still has `status.type` set to `open`. Leave it alone for now. Anthropic doesn't react to the upload immediately; it checks `review-responses/` on a schedule, and we are supposed to allow a day. This one went in on the last of its 7 days, which is fine provided the file is valid. The deadline is measured against when we wrote a valid file, so it counts even if Anthropic's check reaches it after the 7 days are over.

**Case B, written the day before yesterday.** It also reads `open`, and here the day has passed, so treat the file as suspect. Anthropic doesn't tell us when a file is invalid. Please compare it with the rules for a valid file, starting with these:

- The ID in the file name matches `case_id` and starts with `rvc_`.
- `schema_version`, `case_id`, `submitted_at` and `determination` are all present, with no unlisted fields.
- Every `item_id` in `verdicts` belongs to the Safety Case.

Then write the corrected file to the same path. We can still do that because Case B is open and Anthropic hasn't read a valid response for it. The first valid one it reads is the one that counts, so check the `determination` before you upload.